Rafael already has working code that parses tool results from a Model Context Protocol (MCP) server. Now that some slow calls return a handle to poll, he assumes he needs a second parser for whatever arrives at the end, along with a new way to spot errors.

Under the MCP Tasks extension, which lets servers run long operations asynchronously, the final output keeps its familiar shape. Once a task's status reaches `completed`, its `result` field contains exactly what the original request would have returned synchronously, so Rafael can feed it to his existing parser. When the status is `failed`, he reads the `error` field instead, which contains the JSON-RPC error.

Both fields arrive in the response to `tasks/get`, the polling call made with the `taskId`. His client checks the status first, then picks `result` for `completed` or `error` for `failed`.